A help center widget sends its FAQ entries to Claude as separate pieces and wants to highlight the entry behind each answer. The developer's parser looks for character offsets, finds none, and highlights nothing.

The FAQ went to the Claude Messages API as a custom content document, meaning a `document` whose `source` is a list of text blocks. Citations to that type locate passages by block, and their `type` is `content_block_location`:

```json
{
  "type": "content_block_location",
  "cited_text": "The exact text being cited",
  "document_index": 0,
  "document_title": "Document Title",
  "start_block_index": 0,
  "end_block_index": 1
}
```

`cited_text` is the quoted passage, `document_index` and `document_title` identify the document, and the two block fields give the range within its `content` list. The parser should read `start_block_index` (0-indexed) and `end_block_index` (exclusive) to find the FAQ entries to highlight.